A reward specialist at a manufacturer has been asked to sort roles into groups of comparable worth, and he wants to know whether the Ravio connection his team uses in Claude has anything for that job.

It does. The Ravio MCP, which connects Claude to Ravio's compensation data, lists two tools for equal value categories: one named for creating the categories and one named for adding a role to a category.

```
create_equal_value_categories
add_role_to_equal_value_category
```

The same tool list in the Claude marketplace holds two check tools, both with `euptd` in the name, one ending in `first_time_setup` and the other in `readiness`:

```
check_euptd_first_time_setup
check_euptd_readiness
```

All four belong to the Ravio MCP, which is open to users with an Admin, HR, Market Analyst, or Recruiter role on a paid Ravio plan.